**I renamed my project folder and now my Claude Code hooks don't seem to run. Did renaming break something, and how would I even know?**

It may have. Moving or renaming the project folder can make settings such as its hooks stop applying. Claude Code 2.1.361, released January 6, 2027, added a warning for this situation, so the problem is reported to you when it happens. The warning also shows the `/cd` command that restores the settings. Run the `/cd` command it gives you, and the project's settings, hooks included, apply again. Hooks are one example of what can be affected, so pay attention to the warning even in a project where you rely on other settings.